While drafting a budget request for better tooling, a VP of engineering needs a published figure for how much of a developer's week goes to working on the interfaces between services. Postman's 2025 State of the API report supplies one. It found that 69% of developers spend more than 10 hours a week on API-related work.

The report also identified where the time goes: testing, development and documentation were the most time consuming. When he cites the number, he should attribute it to Postman and date it to the 2025 report. Anthropic's case study on Postman uses this finding as background for why Postman set out to build an AI-native experience with full context of a developer's workflow.